Wei spent half an hour searching Anthropic's client library for a method that would start his saved cloud coding job from a pipeline. The job is a Claude Code routine: a prompt, repositories and connectors saved in Claude Code on the web. No such method exists, because the experimental routine fire endpoint is not in the SDK. Its token model differs from Claude Platform authentication: it takes a per-routine bearer token created at claude.ai/code/routines instead of an access token or Developer API key. Typical callers, such as CI jobs and alerting webhooks, send the HTTP request directly, and Wei can do the same:

```bash
curl -X POST https://api.anthropic.com/v1/claude_code/routines/$ROUTINE_ID/fire \
  -H "Authorization: Bearer $ROUTINE_TOKEN" \
  -H "anthropic-version: 2026-10-21" \
  -H "Content-Type: application/json" \
  -d '{"text": "Sentry alert SEN-4521 fired in prod. Stack trace attached."}'
```

The call requires a claude.ai Pro, Max, Ultra, Team or Enterprise plan with Claude Code on the web enabled.